**Claude Fable 5.2 wrote half an answer and then got cut off by a safety block. Am I paying for the half I got?**

Yes. When a request to a Claude Fable model (Fable 5.2, Fable 5.1, or Fable 5) is blocked midstream, meaning after Claude has started responding, two things are charged: the input tokens and the tokens streamed before the block. Both are billed at the rates of the model that produced them, which in your case is Fable 5.2.

If automatic model switching then moves the conversation to a fallback model, that model's response is charged separately at its own rates. Blocks that occur before any output follow different billing rules.